A development lead is asked by a skeptical colleague for one real case in which bugs found by an AI led to shipped fixes in a well-known project. Anthropic's cybersecurity solutions page offers Mozilla. In March 2026, Mozilla shipped fixes for vulnerabilities found by Claude Opus 4.6.

Anthropic describes Claude Opus 4.6 as "the model that found hundreds of bugs in open source software that survived decades of human review." The lead should keep the two statements apart when repeating them: the March 2026 fixes concern Mozilla, while the "hundreds of bugs" description is Anthropic's characterization of the model's work on open source software in general. Anthropic cites the case under the heading "Tipping the scales to defenders," as an example of model capability used to help defenders ship fixes.